A "no data" label is a last resort in an S&P Global deal flow digest. When a company expected to show activity comes back empty, its legal entity name or another identifier is tried first, and the label is applied only once every fallback has failed. The query being retried takes a batch of identifiers, the company-side role and a date range: `get_rounds_of_funding_from_identifiers(identifiers=[batch], role="company_raising_funds", start_date="YYYY-MM-DD", end_date="YYYY-MM-DD")`. This is Step 3, "Pull Funding Rounds," of the funding-digest skill.